**Q: We have users who signed up long before their company set up MCP Enterprise-Managed Authorization. I was going to key everyone on email. Good plan?**

Email should be the fallback, not the primary key. An ID-JAG (Identity Assertion JWT Authorization Grant, the token issued by the enterprise identity provider) always contains a subject claim, while the email claim is only sometimes present. For account linking, your MCP Authorization Server should use the subject claim as the primary stable identifier for the user. The email claim helps with exactly the group you describe: fall back to it to match pre-existing accounts that were created before enterprise-managed authorization was configured.